**Q: I'm curious what usually goes wrong in data clauses. Does Anthropic's legal plugin have a list of the usual suspects for its contract review?**

It does. The /review-contract skill names five common data protection issues. The first is having no Data Processing Agreement/Addendum (DPA) when personal data is being processed. The second is blanket authorization for sub-processors without notification. Third is a breach notification timeline longer than regulatory requirements. Fourth is the absence of cross-border transfer protections when data moves internationally, and fifth is inadequate data deletion provisions. Claude assesses a contract's data protection terms against the organization's playbook, or against generic standards if no playbook is configured and the user chooses a generic review.